Before sending a raw HTTP request about the work queue of a self-hosted Claude Managed Agents environment, check three things. First, the credential is an API key in `x-api-key`, not the worker's environment key. Second, the sending machine is not the worker host, where `ANTHROPIC_API_KEY` would be exposed to the agent's tool calls. Third, the request includes the `managed-agents-2026-04-01` beta header. These checks apply to reading queue statistics with `GET /v1/environments/{id}/work/stats` and to ending a work item with `POST /v1/environments/{id}/work/{work_id}/stop`.